Working directly in the general ledger (a business's master record of transactions) through an AI partner was something Intuit first allowed its customers to do on December 8, 2026, by Anthropic's account. The product that introduced it was the QuickBooks in Claude plugin, which Anthropic built in partnership with Intuit.